A hackathon organizer gives every team an agent session with a five-dollar limit and promises sponsors that no session can cost a cent more. Several sessions finish slightly above the line, and she suspects a bug.

The behavior is expected for Claude Managed Agents sessions with async tools (beta, header `managed-agents-2026-04-01`), in which the agent makes tool calls from short scripts and keeps working while they run. When a session budget is set, the server checks it at two points: before each model request and when a script makes a call. Work that is already open can continue at the cap, so the session's list cost can pass the budget. She should describe the budget to sponsors as a limit that can be exceeded. The amount is in cents, so "500" is $5, and it must be set in the request that creates the session because it can't be added later.